**Failed and Cancelled runs**

For a Claude Code cloud scheduled task (formerly a routine, in research preview), **Failed** means the run's session didn't finish normally: it may have stopped unexpectedly, ended on an error, or been archived before the run started. **Cancelled** means the run didn't fail and its session was archived. Archiving the session of a run that succeeded switches its status to **Cancelled**, and nothing in the task needs to change because of it.